Two agents were removed on the same afternoon at a sports-statistics site, one archived and one deleted outright. The operations dashboard promptly showed the first agent's jobs as retired, while the second agent's jobs still looked live.

The jobs are deployments in Claude Managed Agents (beta, header `managed-agents-2026-04-01`), and the dashboard listens for the `deployment.archived` webhook. That event fires when a deployment is archived directly or when its agent is archived, which explains the first case.

Deleting the agent behaves differently, and the result depends on whether the deployment has a schedule. A scheduled deployment is archived at its next scheduled run, so a weekly match-recap job keeps its status until that run comes due. A deployment without a schedule is not archived automatically at all. To retire that one and receive `deployment.archived`, the team archives the deployment directly.